**Decision guide: which dimension assigns cost to an owner?**

The Claude API's Get Cost By Dimension endpoint (`GET /v1/organizations/analytics/cost`) fills a field in each row's `group` object only when that dimension is in `group_by[]`. The endpoint is in beta (`anthropic-beta: analytics-usage-cost-2026-08-24`), takes a `read:analytics` or Admin API key, and is closed to organizations with HIPAA readiness enabled.

- **A child organization:** choose `organization_id`. On a parent organization's report across its children, it is the child's UUID.
- **A workspace:** choose `workspace_id`, a tagged workspace ID. A Claude Platform organization's default workspace has an ID in the report. A Claude Enterprise organization's default workspace, its only one, reads null.
- **A team:** choose `rbac_group_id`. The `rbac_group_...` ID is spelled as in the activity resources and can be sent back in `rbac_group_ids[]`. Someone in several groups counts fully in each, so rows overlap and may exceed the org total, which comes from the same query without `group_by[]`. Null is the one unassigned row for users in no group on that UTC day.
- **A user profile:** choose `user_profile_id`, a tagged `uprof_` ID that is null when the usage named no profile.
- **Claude Managed Agents work:** choose `session_id` for the session that incurred the usage, `environment_id` for where it ran, or `deployment_id` for what started it. All are null outside a managed session, and `deployment_id` is also null when no deployment started the session.
- **A label such as a cost code:** group by a tag. `group.tags` nests values under a namespace, as in `{"claude_project": {"cost_code": "CC4410"}}`, with null where usage has no value for the key. Key matching ignores case, so the returned key's case may differ from yours. Under `claude_apps`, a value outside the key's values appears as `anthropic:unknown:<id>`, or `anthropic:unknown` without an ID, and both labels are filterable.